Ten string formats are supported in schemas for structured outputs, the Claude API feature that holds responses or tool inputs to a JSON schema. Four relate to time: `date-time`, `time`, `date` and `duration`. Five relate to addressing: `email`, `hostname`, `uri`, `ipv4` and `ipv6`. The last is `uuid`. Format support does not extend to string length, because the constraints `minLength` and `maxLength` are not supported.